**Who settles what: a comparison of decision types in the Claude Code Migration Kit**

The rulebook template in Anthropic's Claude Code Migration Kit, `templates/RULEBOOK.md`, opens with a meta-rule: if two agents could answer a question differently, the answer goes in the rulebook. Later sections route several kinds of question away from the individual implementer, the role that translates files, and each kind ends up in a particular place.

| Question | Where it is settled | What the template says |
|---|---|---|
| How are imports written? | Rulebook section 4, naming and output paths | Decide once, or every implementer rediscovers it |
| Which module owns a shared type or helper? | Rulebook section 4 | An unassigned shared type becomes N incompatible local copies |
| How is the gap handled at a given site? | `migration/inventory.tsv` | Looked up, "not made by implementers" |
| Was a departure from the process approved? | The deviation log, section 7 | Written at gates, by the human or with the human's sign-off |

The first two are written down as rules. For the import specifier convention, the template cites TypeScript nodenext, under which `.ts` files are imported with `./mod.js` specifiers. For home modules, it covers every shared type and helper the translations import, and names the value union, type-dispatch helpers and repr emulation.

The third is recorded per site. Section 5, "The gap inventory," leaves a placeholder for the migration's own gap, suggesting lifetimes, ownership or nullability, and the inventory file carries one row for each site.

The fourth depends on a person. According to the template, "A deviation nobody logged is a deviation nobody approved," and Run 1's skipped review pass is the model entry.